Diners use a restaurant's wine-pairing chat at the table. A backup model has just recommended a bottle, the diner asks about a cheaper one, and the developer needs to know what to send.

The chat is a message thread (beta header `message-threads-2026-08-12`) with server-side fallback on the Claude API. The `fallback_message` entry in `usage.iterations` shows that the fallback model's turn wasn't stored, so continuing from its `id` won't work. Send a new request with `"thread": {"type": "create"}` containing the full conversation, the fallback model's recommendation, and the diner's new question. Keep the `server-side-fallback-2026-07-01` beta header on it.

That request can take two forms. It can repeat `model`, `fallbacks`, and the other parameters unchanged, which stores a thread only if the requested model answers. Or it can use the `model` from the `fallback_message` entry, omit `fallbacks`, and send parameters which that model accepts.